# Questions and answers: citations in the dsar-response skill

The dsar-response skill, in the privacy-legal plugin of Anthropic's claude-for-legal repository, drafts replies to Data Subject Access Requests (DSARs).

**What must be cited?** Every exemption, meaning each ground for withholding or retaining data. Step 4 tells Claude to research the rule and give a pinpoint cite to the controlling statute, regulation or case for each one that plausibly applies, such as third-party privacy, privilege, trade secret, security, legal obligation to retain, establishment or defense of legal claims, transactional necessity, backup rotation accommodations or freedom of expression. Because scope varies by jurisdiction and regime, Claude must verify currency and flag uncertainty.

**Why so strict?** A regulator may ask why data was not deleted, and "we had a legal obligation" needs a citation. All claimed exemptions are therefore documented. The skill's recurring questions concern other people's data that needs redaction, specific retention obligations, active litigation holds, and backup or technical-feasibility accommodations, which are to be documented and not used as a general excuse.

**How does a reviewer learn whether a research tool was used?** Before emitting either letter or the internal exemption analysis, Claude checks for a reachable legal research connector: Westlaw, an EUR-Lex or regulator-site connector, or a firm-configured research MCP. If none is configured, or none returns results, the Sources line of the internal reviewer note says so. The skill's sample entry reads:

```
not connected — cites from training knowledge; claimed exemptions, response deadlines, and extension mechanisms are especially fabrication-prone, verify before asserting any exemption to a data subject or regulator
```

**Does the data subject see that warning?** No. The reviewer note sits on the internal exemption analysis and cover memo, not on the outward-facing letters, and no standalone banner is emitted. Per-citation `[model knowledge — verify]` tags stay inline.